**The `amount` body parameter**

`amount` is the new per-user spend limit in a request to the Claude API's Approve Spend Limit Increase Request endpoint. It is a non-negative integer written as a decimal string, in minor units of the organization's billing currency, which are cents for USD.

```json
{"amount": "50000", "period": "monthly"}
```

For an organization billed in USD, this body gives the requesting member a monthly limit of $500.00. The value is quoted because the parameter is a string.